# Worked example: one proof through math-olympiad's Haiku settings

Suppose the math-olympiad plugin for Claude Code is running on Haiku and has a candidate proof of a competition problem. The settings below come from the skill's `model_tier_defaults.md`, which scales parameters for the Haiku, Sonnet and Opus tiers and names no model versions. It says its limits are diminishing returns from extra voters and the lower individual reliability of Haiku verifiers, not budget. For Haiku, the prescribed answer is width rather than depth.

**The pattern sweep.** All 12 of the skill's verifier patterns, its adversarial checks, apply to the proof. The file reasons that Haiku can follow a checklist and that the patterns are the scaffold. Sonnet sweeps all 12 too, and Opus assigns each one its own agent.

**The vote.** The budget is 7 verifiers, decided by 5 confirms or 3 refutes. Imagine that two verifiers misread a correct step and refute. Under Sonnet's threshold of 2 the proof would be refuted. Haiku's threshold is 3, set higher because the file treats its verifiers as noisier and does not want two confused ones to kill a correct proof. If the other five confirm, the proof passes. Had a third refute arrived first, the outcome would have been decided, and the pigeonhole exit stops the vote at that point.

**The write-up.** After verification passes, Haiku produces 3 drafts and a comparator picks the cleanest. The file says this pass matters "MORE not less" because Haiku's raw output is rougher. Sonnet writes 2 drafts, and Opus writes 3 under differing instructions.

No stage is skipped for Haiku. The file gives it the full harness on the grounds that the skill's value is highest where the base model is weakest.